# Worked example: a latency question in Grafana's Claude-powered assistant

Anthropic's article on the benefits of agentic coding uses Grafana to illustrate what it calls democratized access to complex development capabilities. The idea is that tasks requiring deep expertise become achievable whatever a developer's specialization, when Claude serves as a thinking partner.

**The tool.** Grafana's Claude-powered intelligent assistant lets a user extract insights from observability data by asking in natural language.

**The question.** A user asks: "What's causing latency spikes in the checkout service?"

**What the assistant does.** By Anthropic's account, which names no particular model version, Claude automatically takes these steps:

1. It identifies the relevant metrics.
2. It constructs appropriate queries in PromQL and LogQL, two query languages.
3. It correlates data across systems.
4. It presents actionable insights.

**What changed.** The article says that analysis of this kind could previously be performed only by someone with specialized query language expertise. With the assistant, the user supplies a plain question and Claude writes the queries.

**The same pattern elsewhere.** Anthropic argues that the pattern extends across domains and gives three cases:

- Someone who is primarily a frontend developer can optimize database queries.
- A backend specialist can improve UI performance.
- A junior developer can tackle infrastructure automation.

Each case has a person working outside their specialty or experience level, like the Grafana user who lacks query language expertise. The article concludes that the barrier to contributing across the full stack drops significantly.